A desktop writing assistant has a Stop button. At present it only sets a flag so the app discards Claude's reply, while the network request continues and may be retried for an answer nobody will read.

With the Anthropic Java SDK on Java 9 or later, canceling the future of an asynchronous call does the real work. It aborts the call's HTTP request and stops any retries. The app keeps the `CompletableFuture` that the call returns and cancels it from the button handler:

```java
CompletableFuture<Message> message = client.async().messages().create(params);

// when the user presses Stop
message.cancel(true);
```

Here `client` is an `AnthropicClient`, `params` is the `MessageCreateParams` for the request, and `cancel` is the standard Java method. The version condition matters because the SDK itself also runs on Java 8, while this cancellation behavior applies from Java 9 onward.